The `--from` option gives `axt-verify` a checkpoint file for the Access Transparency transparency log (beta), and two defects in that file end the run with exit status `1`, a verification failure. One is a signature that does not verify under the ECDSA key built into the release you are running. The other is an origin that is not your organization's, and this origin rule applies to a file passed with `--from-trusted` as well.